In Claude Code v2.1.144 through v2.1.152, `/model` applied to the current session only, and the `d` key in the model picker saved a default. That arrangement differs from current behavior, where `Enter` in the picker or a typed `/model <name>` saves the choice as the default for new sessions, and `s` in the picker limits the switch to one session.